**Why a TypeScript Agent SDK session warns about its permission setup**

Combining a permission callback with an allowed-tools list, or with bypassed permissions, leaves the callback shadowed in the Claude Agent SDK for TypeScript. Starting with release 0.3.198, the SDK flagged that combination at runtime with a warning. The two settings that trigger it are `allowedTools` and `bypassPermissions`, and the callback that they shadow is `canUseTool`.